Claude Opus 5.6 has a lower per-token cost than Claude Opus 4.6, 4.5 and 4.1, although the same text can take more tokens. Among the changes for Messages API code coming from these models, thinking is always on, and both thinking budgets and sampling parameters (`temperature`, `top_p` and `top_k`) are rejected. Code from Claude Opus 4.5 or 4.1 also faces the rejection of prefill, meaning a prefilled assistant turn at the end of `messages`.